**Q: I figured web fetch results in the Claude API were always plain text, but my parser broke on one. What else can come back?**

Plain text is only one of two possibilities. Inside a Messages API `web_fetch_result`, the `content` field is a `document` block, and its `source` is either a base64 PDF or plain text:

```json
{"type": "base64", "media_type": "application/pdf", "data": "..."}
```

```json
{"type": "text", "media_type": "text/plain", "data": "..."}
```

Branch on `source.type` or `source.media_type` before you touch `data`. The same `document` block also has a `title`, which may be null, and a `citations` configuration, which may also be null. When `citations` is present, its `enabled` boolean defaults to false. A parser that assumes a title and text data will fail on valid responses.